**Q: Every Claude Agent SDK example I've looked at sets just the tool list and the permission mode. Is that really all the configuration there is?**

There is more. `allowedTools` (tools to pre-approve) and `permissionMode` (for example `"acceptEdits"`, which auto-approves file edits) are only two of the fields in the `options` that you pass to `query`. The options also include `systemPrompt`, which gives Claude a custom system prompt, and `mcpServers`, along with others. They are all set on the same options object. In Python, `ClaudeAgentOptions` spells the system prompt field `system_prompt`:

```python
from claude_agent_sdk import ClaudeAgentOptions

options = ClaudeAgentOptions(
    allowed_tools=["Read", "Glob"],
    permission_mode="acceptEdits",
    system_prompt="You are a senior Python developer. Always follow PEP 8 style guidelines.",
)
```

The Python and TypeScript SDK references list the full set.